The Zoom plugin's authentication pattern for the Meeting SDK on Electron sets a guardrail for failed authentication: "Fail fast on auth callback errors and show actionable logs." The auth callback is what the Electron app waits on after sending the SDK JWT (JSON Web Token) to the auth module. The plugin is partner-built and is hosted in Anthropic's knowledge-work-plugins GitHub repository.